**Q: Did Anthropic quote any real user when it announced the Cowork and chat merger? What were they doing with Claude?**

It quoted Andrew Keller, identified as a Senior Economist, in the September 16, 2026 announcement that Claude Cowork and chat were merging into one Claude. Keller described a legal research workflow: "I could have Claude pull up [my legal research database], and it would pull all the cases, read them, figure out which other cases I might need, download them, and store them in a folder for my personal review." In his account, Claude handled retrieving, reading, identifying further cases, downloading, and filing, while the review of the stored cases stayed with him.